If your back end builds its scope list by joining every scope that the app has turned on, an older Linked billing app can end up with refused requests. Linked billing, in beta on Claude Platform OAuth, accepts the deprecated `org:billing_attribution` only when it is sent alone. Adding `offline_access` to it fails, and so does adding `billing:attribution`. In both cases the pushed authorization request comes back with `invalid_scope`.